# Troubleshooting: a Claude Agent SDK agent cannot invoke a skill

**Symptom:** You wrote a skill, a markdown file that gives the agent specialized knowledge or a workflow, but your Python or TypeScript agent has no access to it during `query()`.

**Check 1: Does the skill exist on disk in the right shape?** The Claude Agent SDK offers no programmatic API for registering skills, so nothing in your application code can define one. Create the skill as a file at `.claude/skills/<name>/SKILL.md`.

**Check 2: Is its location being read?** Discovery happens through `settingSources` (`setting_sources` in Python), the option that selects which filesystem settings load. Skills in the project's `.claude/skills/` folder are found automatically when the list contains `"project"`. A list such as `["user"]` or `[]` leaves that source out.

**Check 3: What is the `skills` option set to?** This option governs which skills the main agent can invoke.

| Value | Effect |
| :- | :- |
| omitted | Discovered user and project skills are enabled and the Skill tool is available, as in the Claude Code CLI |
| `"all"` | All skills can be invoked |
| a list of skill names | The named skills can be invoked |
| `[]` | All skills are disabled |

With a list of names, confirm that your skill's name appears in it. An empty list turns off every skill, even ones that were discovered.

**Check 4: Did you pass a `tools` list?** When you supply one, add `"Skill"` to it. Claude invokes skills through the Skill tool, so that entry has to be present.